**Finding out why a Claude Code Remote Control session stopped**

The terminal where `claude remote-control` is running holds the specific error when a sign-in or organization settings problem halts a Remote Control session. The detail comes right after the text `Session failed:` in that terminal's output. Checking it is the step to take when the Remote Control session itself displays the general notice `Claude Code stopped because of a problem with your sign-in or organization settings`.